A client that sends a user message to a Claude Managed Agents session and connects to the SSE (server-sent events) stream afterwards can miss events. Anything that happened before the connection opened is not delivered on that stream. The fix is to reverse the order. In the Java SDK, call the beta method `client.beta().sessions().events().streamStreaming(session.id())` first and `client.beta().sessions().events().send(...)` second. This ordering is known as the stream-first pattern.